A request that switches thinking off can work against one Claude model and be rejected by another. Two things decide the outcome on the Claude API: which model receives the request, and which effort level accompanies it, since models that permit the change do so at some levels. The change itself takes two forms, thinking off and up-front thinking off. Before planning a latency improvement around either form, a developer confirms that the target model accepts it at the intended effort level.